**Q: Do I have to add myself somewhere before I can try my brand-new Sign in with Claude app?**

No. Whoever created the OAuth app in the Claude Console is a test user from the start, so you can sign in right away. Other people can't yet. Every new app for Sign in with Claude, which is a beta service, begins in testing, and during testing only the people on the app's **Test users** list can sign in. Anyone else sees a message saying the app is in testing, and if they return to your app, it receives `access_denied`. Belonging to your team doesn't change that: colleagues have to be added to the list like any other tester.